"Learn the altitude dance" is the core principle of Decision Tree Navigation, Skill 5 of the scientific-problem-selection skill in Anthropic's bio-research plugin. The principle asks a researcher to move back and forth frequently between Level 1, full immersion in experimental details or coding, and Level 2, where the researcher steps back, clears their head and evaluates as if someone else did the work. According to the skill, the two levels cannot be done simultaneously, so they have to be alternated deliberately.